**Where trust for the RFC 7523 jwt-bearer grant is recorded**

An organization on the Claude API can trust an external identity provider (IdP) for the jwt-bearer grant of RFC 7523. That trusted OIDC provider is recorded in a `FederationIssuer` object, whose ID takes the form `fdis_...`. To inspect one, call `GET /v1/organizations/federation_issuers/{federation_issuer_id}` using an `org:admin`-scoped OAuth access token; the endpoint refuses Admin API keys.